`ISetVideoOrderHelper`, the Windows-only gallery ordering helper of the Zoom Meeting SDK, works as a three-step transaction. First, `SetVideoOrderTransactionBegin()` opens it and clears any previously prepared order. Second, `AddVideoToOrder(userId, position)` is called for each user to be placed. Third, `SetVideoOrderTransactionCommit()` commits the order. The begin and commit calls each return an `SDKError`, which the Zoom plugin's Windows Meeting SDK guide compares with `SDKERR_SUCCESS`:

```cpp
#if defined(WIN32)
SDKError err = orderHelper->SetVideoOrderTransactionBegin();
if (err != SDKERR_SUCCESS) return;

orderHelper->AddVideoToOrder(hostUserId, 0);
orderHelper->AddVideoToOrder(presenter1Id, 1);
orderHelper->AddVideoToOrder(presenter2Id, 2);

err = orderHelper->SetVideoOrderTransactionCommit();
if (err != SDKERR_SUCCESS) {
    // Commit failed
}
#endif
```